**Three teams, three verdicts: auditing inherited evals for Claude API apps**

Each team below already had an eval, meaning cases, a runner and a grader. In every instance all three parts were audited and the findings reported before anyone decided how much to reuse.

**Team one: full trust.** The audit passed and the owner stood behind the eval. The expected outputs, also called gold, were human-verified. The eval became the starting point and its grading was kept, with the existing grader wrapped and left unrewritten.

**Team two: partial trust.** The owner's summary was that the inputs were fine while the grading was unreliable. The gold had come from one of the Claude models being compared, and the grader scored by reference match, meaning similarity to that gold. Such scoring rewards imitation of whichever model wrote the gold, a bias that matters most when that model is the incumbent in a migration. The inputs stayed and the grading was rebuilt around a pairwise judge. A rubric would also have served, as would human-verifying a sample of the gold first.

**Team three: no trust.** The eval convinced neither the audit nor the owner. It was not discarded; it became one source of inputs among several.

All three teams then took the same further step and identified where realistic inputs could come from, because an existing eval does not remove that question. They began with production transcripts or logs, the highest-fidelity source, which is usable when the owner is comfortable with it and retention and PII constraints permit.